Three complaints reach the development director of a housing nonprofit in one week. A grant writer is tired of describing the program to Claude over and over. A new hire cannot match a colleague's well-tuned prompt. The database manager keeps exporting donor records and pasting them into a conversation.

Each complaint matches an example in Anthropic's webinar "Claude for Nonprofits: Moving Your Workflow Beyond Chat", which presents three steps past chat. For the grant writer, the webinar describes a Project that holds the team's grant context so no one re-explains the program. For the new hire, it describes a Skill that codifies the team's best prompt so everyone gets the good version. For the database manager, it describes a Connector that pulls donor data straight from the source instead of a pasted CSV. The session is available on demand and shows these steps on real nonprofit workflows.